**Running Keycloak? Name the access you want**

Deployments that use Keycloak as their authorization server always state the requested access on the credential. Other authorization servers let you leave it unstated, in which case their own rules determine what the agent gets. The value is one string with spaces between scopes, and it goes in `scope`, next to `type` and `mcp_server_url`:

```json
"auth": {
  "type": "wag",
  "mcp_server_url": "https://mcp.example.com/tickets",
  "scope": "tickets:read"
}
```

This is the `auth` object of a `wag` vault credential, used for workload authorization grants (beta) in self-hosted Claude Managed Agents.